Beatriz paints pet portraits on commission. She spends hours on unusual color and composition, but buyers mostly write back about how the picture reminds them of their dog. She has been quietly frustrated and has never put the cause into words.

Claude Academy's Creative Value Lens lesson, in the AI Fluency for Creative Work course, teaches that mismatches between a creator's priorities and those of the audience or market are worth surfacing and naming. The lens supplies the terms: Expression is the experience a work produces, Connection is the relationship it facilitates, and Distinctiveness is what makes it unlike any other work. Using them, Beatriz might write that she prizes Distinctiveness while her buyers seem to prize Connection. Surfacing such a gap between what a creator values and what the market values is one of the lesson's stated learning goals.